An IT administrator, Chen, gets a ticket from a developer whose recent conversations with Claude don't show up in VS Code. The developer has the right folder open and has already looked under **Archived sessions** and in the **Cloud** tab. Chen checks the configuration and sees that the machine uses the `claudeProcessWrapper` setting and an extension older than version 2.1.304.

That combination has a specific fix. Anyone who uses the `claudeProcessWrapper` setting should update the Claude Code VS Code extension to version 2.1.304 or later to see missing conversations. After the update, the developer looks again in **Session history**, at the top of the chat panel, or in the sessions list behind the Claude icon in the Activity Bar. Older conversations may still be absent, because Claude Code deletes sessions after 30 days by default.